An engineer at a logistics firm, Wanjiru, gives Claude five tools for tracking shipments through the Claude API. The tool definitions are long and never change, and she would like to stop having them processed afresh on every request. Her first idea was to tag all five definitions one by one.

Prompt caching handles this with a single marker. To cache tool schemas, she adds a cache control field to the last tool in the tools list:

```python
last_tool["cache_control"] = {"type": "ephemeral"}
```

In this Python line, `last_tool` is a copy of the final entry in her list, which she puts back in the final position before sending. The first request writes the tool schemas to the cache, and follow-up requests with identical tools read from it. If the tools are shorter than the minimum cacheable length, nothing gets written.